A script for a document-translation service computes average cost per call by dividing cost by request count. It worked until the developer added a breakdown by kind of charge, and now it crashes on a missing number in every row.

This is expected behavior of `GET /v1/organizations/analytics/cost` in the Usage and Cost Analytics API (beta). When `group_by[]` includes `cost_type` (tokens, web search, and so on) or `token_type` (for example `cache_read_input_tokens`), the `requests` field in `cost` is `null` on every row. Either dimension alone triggers it. The per-call average needs a query that leaves both out, as in this Python SDK call:

```python
client = anthropic.Anthropic()

rows = client.beta.organization.analytics.cost.list(
    starting_at="2026-09-01T00:00:00Z",
    ending_at="2026-10-01T00:00:00Z",
    group_by=["model"],
)

for row in rows:
    print(row.group.model, row.cost.amount, row.cost.requests)
```

The detailed breakdown remains a separate query, used for amounts only.